Someone who uploads a contract, spreadsheet, or slide deck to Claude in Chat gets back a new version, while the original is not edited in place. Working inside a contained environment, Claude handles .xlsx, .pptx, .docx, and .pdf files, building slides, running analyses, or adding suggested edits like redlines. The finished files can be opened in Drive or downloaded. These capabilities require granting Claude access to external data sources, which is done at the prompt by turning on "Allow limited network access."